A contact profile built from Common Room data may not have something to show under every heading. One person may have website visits on record while another has none. Claude's instruction in this case is to keep a section only when Common Room sent back data for it and to leave every other section out. That direction comes from contact-research, a skill in the partner-built Common Room plugin published in the anthropics/knowledge-work-plugins repository on GitHub.